**Migrating Claude Tag channels when some runners are limited to certain members**

A bulk job that repoints `environment_id` across many Slack channels will fail on any channel whose self-hosted runner pool is open to only some members. Changing or clearing that channel's environment returns `400`, and so does putting a channel or workspace on such a pool. Moving on or off is an organization owner's job in claude.ai. Claude Tag calls this a restricted pool, and its beta API for Claude Enterprise organizations reports `runner_pool_restricted`, unless the refused request also set the channel up.